Claude Code is able to execute `ant` commands for you. The `ant` CLI is the command-line tool for the Claude API, and once Claude Code can run it, a request in ordinary language is enough to act on your API resources directly. You might ask, for instance, "List my recent agent sessions and summarize which ones errored." One prerequisite applies: the `ant` CLI has to be installed and authenticated first.